**If I never set an output type on Voyage AI embeddings, what format do I get? Am I losing accuracy?**

You are getting the most accurate format. The `output_dtype` parameter, which selects the data type of returned embeddings on supported Voyage AI models, defaults to `float`. Each embedding then arrives as a list of 32-bit (4-byte) single-precision floating-point numbers, and that type provides the highest precision and retrieval accuracy.

This Python call with the `voyageai` package returns a vector of 1024 floats:

```python
import voyageai

vo = voyageai.Client()
result = vo.embed(["Sample text 1"], model="voyage-4", input_type="document")
print(result.embeddings[0])
```

The other types (`int8`, `uint8`, `binary`, `ubinary`) use lower precision to reduce storage, memory, and costs. These embeddings come from Voyage AI, a provider you can pair with Claude, as Anthropic has no embedding model.